# Accessibility-review with and without connectors

The accessibility-review skill in Anthropic's Design plugin (knowledge-work-plugins repository) audits a design or page against the WCAG 2.1 AA accessibility standard. It works standalone, and it has extra instructions for two kinds of connector, meaning connected tools such as Figma.

| Setup | What the skill tells Claude to do |
|---|---|
| Standalone | Audit the design or page and write the report. |
| Design tool connected | Inspect color values, font sizes and touch targets directly from Figma, and check component ARIA roles and keyboard behavior in the design spec. |
| Project tracker connected | Create a ticket for each accessibility finding, carrying its severity and WCAG criterion, and link findings to existing accessibility remediation epics. |

The two connectors serve opposite ends of the audit. A design tool supplies inputs to inspect, whereas a project tracker receives the findings as tickets.

The skill has one output template, a Markdown audit report. Its summary counts the issues found and splits them into Critical, Major and Minor. Four findings tables follow, one each for Perceivable, Operable, Understandable and Robust, and every row records the issue, its WCAG criterion, its severity and a recommended fix. The severity and criterion that a tracker ticket carries are therefore fields that the report already holds.

The skill's caution about its own limits is not tied to any setup. It describes its audit as "a great start" and says that manual testing with real assistive technology, such as the VoiceOver or NVDA screen readers, catches things the audit cannot.